Sanjay's coding assistant receives a message saying that a server's actions have changed. He looks inside it for the new actions and finds only a subscription number.

That message is `notifications/tools/list_changed` in the Model Context Protocol (MCP). On receiving it, an MCP client, the component connected to the MCP server, typically requests the updated list with a new `tools/list` call carrying the standard `_meta` fields. In protocol version 2026-07-28:

```json
{
  "jsonrpc": "2.0",
  "id": 5,
  "method": "tools/list",
  "params": {
    "_meta": {
      "io.modelcontextprotocol/protocolVersion": "2026-07-28",
      "io.modelcontextprotocol/clientInfo": {
        "name": "example-client",
        "version": "1.0.0"
      },
      "io.modelcontextprotocol/clientCapabilities": {
        "elicitation": {}
      }
    }
  }
}
```

The response holds a `tools` array describing each available tool, and Sanjay updates his assistant's tool registry from it. Repeating this step after every such notification forms a refresh cycle that keeps the client's understanding of available tools current.